On Monday morning Yusuf, an administrator at a research lab, switched on per-team cost logging. By lunchtime the people who signed in that day were counted under their teams, but a scientist who had signed in earlier was not.

Yusuf had added this to the Claude apps gateway's `gateway.yaml` and redeployed:

```yaml
admin:
  billing_group_tag: team
```

The scientist's `spend.metered` events, the gateway's per-request cost records, show neither `billing_group` nor `billing_group_ignored`. Her sign-in predates the `billing_group_tag` setting, so she should run `/login` in Claude Code to pick up the change. The alternative is waiting up to `session.ttl_hours` for her sign-in to renew. Yusuf should also confirm that she has set `attributionProject`, runs Claude Code v2.1.327 or later, and trusts the repository's folder.